**Q: Sync helper function and its async version in one file of the Anthropic Python SDK. What do I name the async one?**

Prefix it with `async_`. CLAUDE.md, the contributor guide of anthropics/anthropic-sdk-python, says that when a sync function and its async twin sit side by side, the twin is called `async_<name>`. The pair `to_httpx_files` and `async_to_httpx_files` in `_files.py` follows this convention. The prefix is for functions, and methods have a different rule: a method on an `Async*` class keeps the sync method's name, as `AsyncAnthropic.close()` does. So a standalone async twin gets `async_` in front of the sync name, while an async method gets no prefix at all.